While writing his first server for Claude.ai, a computer science student finds a passage in the protocol's written definition that he considers ambiguous. He also hits what looks like a bug in the software library that he used to build the server. His first thought is to post both in anthropics/claude-ai-mcp on GitHub.

Neither topic is in scope there. The anthropics/claude-ai-mcp repository is the communication hub for Model Context Protocol (MCP) integration in Claude.ai, and it does not cover the MCP specification itself or the MCP SDKs (software development kits).

It points elsewhere for each. The specification question goes to the modelcontextprotocol/specification repository on GitHub. The SDK bug goes to modelcontextprotocol on GitHub, at github.com/modelcontextprotocol. If the student later has trouble connecting his MCP server to Claude.ai, that is a topic anthropics/claude-ai-mcp does cover.